After signing in to an Enterprise Admin Console organization, Claude Desktop users redo their model and notification preferences and their "Always allow" choices for scheduled tasks and Claude tab tasks. They also reset per-tool permissions, apart from turned-off and ask-first choices, which version 20.12914.0 or later keeps. Missing too are project page links, project folder access in Chat, design systems added on the computer, sidebar pins for sessions and scheduled tasks, user-added marketplaces with their plugins, and optional organization plugins that were skipped. None of these is migrated by automatic import.